**House style entry: briefings drafted by Claude Fable 5.1**

Our briefing tool summarizes retrieved documents through the Claude API. Two style requirements need prompt support on Claude Fable 5.1.

**Borrowed wording is marked.** Compared with Claude Fable 5, Claude Fable 5.1 is more likely to carry passages from a document into its summary without quotation marks. The remedy is one complete example of a correct response in the system prompt, with three parts in this layout:

```text
<example>
<user>the request</user>
<response>a correct response</response>
<rationale>why the response is correct</rationale>
</example>
```

Anthropic's version asks for a comparison of two newspapers' reports on a bridge closure. Its response starts with a pair of `[web_search: ...]` lines, conveys each paper's reporting in indirect speech, and quotes only the short phrase "entirely foreseeable." Anyone adapting it should change those two lines to the name of their own tool, so the model treats them as templated tool output and not as text it should print.

**Statements are literal.** Claude Fable 5.1's prose is sometimes denser than Claude Fable 5's, and an instruction that defines "mannered prose" helps. The full instruction describes the habit as substituting metaphor and flourish for direct statement. It contrasts "a parameter worth varying" with the mannered "a dial worth turning," and "this point still matters" with "this point earns its keep." It then gives reasons: the phrases put the writer on display, the reader has to work harder, and metaphors bring along connotations that the writer never chose, which makes them imprecise. Its final direction is to use a literal phrase whenever one is available.